Rewind came to cloud Code sessions in Claude Desktop v1.30096.1, released on 2026-08-13. It could be reached in three ways: the message menu, Esc Esc, or this command:

```
/rewind
```

The same release fixed a bug in which rewound-away messages reappeared when a rewound cloud or Remote Control session was reopened.